**New thinking features always land on Anthropic's own API first, so titles aren't on the cloud providers, correct?**

Not in this case. Thinking titles, which are brief status lines streamed during Claude's reasoning, have beta status through the Messages API on six platforms:

- Claude API
- Amazon Bedrock
- Claude Platform on AWS
- Claude Models on Google Cloud (Anthropic managed)
- Claude Models on Google Cloud (Google managed)
- Microsoft Foundry

Each of them offers titles with every model that the feature supports. The request still has to stream, set `thinking.display` to `"titles"`, and send the `thinking-display-titles-2026-12-01` beta header.

Treat Amazon Bedrock's `bedrock-runtime` endpoint as a separate case. It has its own model list, and Claude 4.6 and earlier models there might reject the header with a 400 error.